# Comparing platforms: the `anthropic-user-profile-id` header in Safety Case reads

The Safety Cases API lets an organization read the flagged messages in a Safety Case. It has beta status for all models and supports the Messages API on three platforms: the Claude API, Claude Platform on AWS, and Claude Models on Google Cloud (Anthropic managed). A reader tool that serves more than one of them can't treat messages sent with a user profile the same way everywhere.

| Situation | Header | Outcome of getting it wrong |
| --- | --- | --- |
| Claude Platform, a key that can read user-profile messages, message has a user profile | Send that profile's ID | 404 for a missing ID or another profile's ID |
| Claude Platform, the same kind of key, any other message | Omit it | 404 if an ID is sent |
| Claude Platform on AWS, any message | Omit it | The read fails |
| Claude Models on Google Cloud (Anthropic managed), any message | Omit it | The read fails |

The header is useful only in the first row. The keys in question are some Enterprise Admin API keys, and only in some organizations.

On AWS and Google Cloud, a user-profile message can't be read through the API. The alternative is its Transcript file in the workspace's Case bucket, where such a bucket exists. All other reads there are confined to messages that one of your Safety Cases lists.

Those two platforms also cap an organization at 40 message reads per minute, answering the excess with 429 errors. A batch of 100 messages has to be spread over several minutes.